An OpenTelemetry tracer provider, once registered by your application, causes the Anthropic TypeScript SDK to emit spans. A span is the trace record of a single operation, and the SDK creates one for every request it sends. Those spans can be sent on to your observability platform. Anthropic's guide "Set up OpenTelemetry with the Anthropic SDK" covers how to get them there.